**If the customer pays Anthropic for a request, it runs under their data agreements, correct?**

No. Linked billing (beta, part of Claude Platform OAuth) changes who is charged, but a request you bill to a customer still runs in your Claude organization, under your data retention and your encryption keys.

These customer settings don't apply to such requests:

- Zero data retention (ZDR)
- Business associate agreement (BAA)
- Customer-managed encryption keys (CMEK)
- IP allowlist

There is also a firm rule on whom you may offer it to: don't offer Linked billing to a customer that needs HIPAA, FERPA, or customer-managed encryption key coverage for this usage.